# When Claude Tag cannot reach something: a decision guide for On-Call Kit users

Claude Tag is @Claude in Slack channels, and its reach comes from an access bundle, the service-account credentials that a Claude org Owner attaches and scopes. Anthropic's On-Call Kit (anthropics/oncall-kit) gives the following checks.

**Are you in a direct message?** A DM with Claude runs on your own claude.ai seat and your limits, without the channel's setup. Move on-call work to the channel, where the connections and the audit trail live.

**Did the probe fail in a thread?** The channel determines access; the person asking does not. You are probably in a channel that the bundle's scope does not cover.

**What does Claude list?** No admin is needed to find out. Click **Configure** in the footer of any Claude reply, or ask:

```
@Claude what can you access from this channel?
```

Asked from the on-call channel, the list should match what the admin attached.

**Can Claude read the repo?** From the on-call channel, send:

```
@Claude read ONCALL.md from {{repo}}
```

Success passes the kit's Phase 4 gate, after which routines can be installed.

**Did either of those two checks fail?** The access bundle is missing that piece. Send the admin the specific gap and leave out the rest of the checklist.

**Are you using the optional weather routine?** Confirm two locations are within the bundle's scope: the channel that the routine posts to, and the Slack canvas that holds its report page.